**Q: Checking my understanding: on Claude Managed Agents, a mid-tier agent can ask a stronger model for help in the middle of a turn?**

That's right. `CMA_consult_an_advisor.ipynb` in anthropics/claude-cookbooks shows a mid-tier working agent consulting a stronger model mid-turn. The stronger model is an advisor, added as a roster entry in `multiagent.agents` with this type:

```json
{"type": "advisor"}
```

The notebook covers the lifecycle of the `anthropic.advisor` thread on the primary stream. It shows how to read the cost of each consultation from the advisor thread's `usage`, and it also covers the redacted delivery arm.